A tooling developer at a telecom company maintains the internal dashboard where all security issues are collected. He doesn't want engineers checking yet another website, so he needs scan results to arrive in his system and to be closable from there.

The Claude Security API, new in Anthropic's October 21, 2026 release, is meant for integrating Claude Security into existing workflows. Through it a team can list and read projects and findings, resolve or reopen findings, and create and manage projects and their repositories. His dashboard can therefore both display findings and change their status. For prompt alerts, webhooks can notify his systems when a new finding lands. The release is in public beta for Claude Enterprise customers.